While Claude works through a long refactor, an infrastructure engineer named Tomas wants to check on things, but he holds off typing because he fears cutting the response short.

Claude Code makes the waiting unnecessary. A command sent while Claude is responding is queued, and it runs after the current turn finishes. Some commands skip the queue: `/status`, `/tasks` and `/usage`, among others, run immediately without interrupting the response.

Dialog commands depend on the display mode and version. In fullscreen rendering, Claude Code also opens dialog commands such as `/theme` and `/help` right away. Before v2.1.234, Claude Code queued those dialogs until the turn finished, so if Tomas sees `/help` wait on an older installation, that delay is the earlier behavior.